**I'm writing response handling for Claude on Amazon Bedrock, and so far I've only branched on "wants a tool" versus "finished". Are there other values I could see for why it stopped?**

Yes, there are more than those two. The stop reason on a Claude response from Amazon Bedrock, read in Python as `response["stopReason"]`, can take values that include these four:

- `"tool_use"`: Claude wants to call a tool.
- `"end_turn"`: Claude finished generating its response.
- `"max_tokens"`: generation reached the output limit.
- `"stop_sequence"`: Claude ran into a stop sequence that you provided.

For a tool use loop, comparing against `"tool_use"` is enough to decide whether to keep going. Keep in mind that leaving such a loop doesn't always mean `"end_turn"`, since `"max_tokens"` and `"stop_sequence"` end it as well.